**Architecture review tomorrow. What are the options for authenticating AKS pods to the Claude API with federated identity, and what differs on Anthropic's side?**

Workload Identity Federation (WIF) gives an Azure Kubernetes Service (AKS) pod two routes, and they differ in which issuer Anthropic trusts.

1. **Entra Workload Identity.** You register your Microsoft Entra tenant as the federation issuer at Anthropic. The pod redeems its Kubernetes service account token for an Entra-issued token, then exchanges that one for an Anthropic access token.
2. **WIF with Kubernetes.** You register the AKS cluster's OpenID Connect (OIDC) issuer at Anthropic instead of the tenant. The pod presents its Kubernetes-projected service account token directly, and the Entra exchange is skipped.

So the first route takes two hops with Entra in the middle, and the second takes one.